**What should the approval message my Claude Code channel sends to my phone actually say?**

Include the tool, what it does, its arguments, and reply instructions containing the `request_id` exactly as received. The local terminal dialog doesn't display that ID, so your message is how the approver learns it. Inside your TypeScript handler for `notifications/claude/channel/permission_request`:

```ts
send(
  `Claude wants to run ${params.tool_name}: ${params.description}\n` +
  `${params.input_preview}\n\n` +
  `Reply "yes ${params.request_id}" or "no ${params.request_id}"`,
)
```

`send()` stands for your own outbound function, such as a POST to the chat platform. Adapt the formatting to your platform, and treat `description` and `input_preview` as untrusted text. Permission relay belongs to Claude Code channels, which are in research preview, and should be enabled only on channels that authenticate senders.